A department head has to rework a colleague's math lesson for a different class and worries about cutting the piece that makes it work.

In math plans from the `k12-lesson-plan-creation` skill, in Anthropic's k12-teacher-skills repository, the place to look is "If you adapt this lesson". It is the last section and comes after the exit ticket. It names the 2–3 parts the lesson depends on, each written as the part itself (a noun phrase) with brief reasoning. One of them is the lesson's central representation, meaning the visual or model students work with, along with a one-sentence why.

The skill puts rationale here, after the teaching path, on purpose: "a teacher prepping reads the arc first, the reasoning second."